Tanium Cloud can supply real-time endpoint data, that is, current data about an organization's devices, to outside AI systems. Its Claude Marketplace listing names two channels for this, open APIs and MCP, and says that the recipient can be any AI agent, any workflow or any security frontier model.